In Claude Sonnet 5.6, adaptive thinking is always on. Under this mode the model chooses how much to think, and the developer steers the depth through the effort parameter. When a Claude API request sets no effort, `medium` applies. This differs from extended thinking, the manual mode configured with `budget_tokens`, which is a feature of earlier models.